**`CLAUDE_STREAM_FIRST_BYTE_TIMEOUT_MS`**

`CLAUDE_STREAM_FIRST_BYTE_TIMEOUT_MS` is a variable set on developers' machines that gives Claude Code a first-byte deadline. The deadline limits how long the first attempt of a streaming request waits for response headers, so a request left unanswered behind a Claude apps gateway is retried sooner. When the variable isn't set, that first attempt can wait 5 to 6 minutes by default. The developer's machine needs Claude Code v2.1.307 or later.